`media_type` and `data` are the two fields that accompany `"type": "base64"` in an image source for the Claude Messages API. `media_type` identifies the format, for instance `"image/png"`, and `data` holds the base64-encoded string. This Anthropic Python SDK call sends such an image to `claude-opus-5-6`, followed by a text instruction:

```python
import anthropic

image_data = "iVBORw0KGgoAAAANSUhEUgAAAAEAAAABCAIAAACQd1PeAAAADElEQVR4nGP4z8AAAAMBAQDJ/pLvAAAAAElFTkSuQmCC"

client = anthropic.Anthropic()
message = client.messages.create(
    model="claude-opus-5-6",
    max_tokens=1024,
    messages=[{
        "role": "user",
        "content": [
            {"type": "image", "source": {"type": "base64", "media_type": "image/png", "data": image_data}},
            {"type": "text", "text": "Describe this image."},
        ],
    }],
)
print(message)
```